Mixed or stale quarters are screened out by comparing dates before any metrics are extracted. Claude writes down today's date, then confirms that the earnings release is within 3 months of it, that the call transcript is dated within ±1 day of the release, and that the 10-Q/10-K SEC filing belongs to the release's quarter. Finally, every document collected must show one and the same quarter. This is the dates checklist that must be passed before Step 3 (Extract Key Metrics) in Anthropic's earnings-analysis skill, found in the earnings-reviewer plugin of the financial-services GitHub repository.